Setting `enabled` to true and storing the instructions "Keep replies short." for a Slack workspace's Claude Tag configuration takes a single request. The JSON body wraps both values in `settings`, the API key goes in an `Authorization: Bearer` header, and the workspace's `slws_` identifier fills `$ID` in the URL:

```bash
curl https://api.anthropic.com/v1/organizations/claude_tag/slack_workspaces/$ID -H 'Content-Type: application/json' -H 'anthropic-version: 2026-10-21' -H 'anthropic-beta: experimental-claude-tag-2026-10-21' -H "Authorization: Bearer $ANTHROPIC_API_KEY" -d '{"settings": {"enabled": true, "instructions": "Keep replies short."}}'
```

This command calls Update Slack Workspace, a beta POST endpoint of the Claude API.